**Choosing between traditional and instant compaction for a long Claude conversation**

Long conversations with Claude can outgrow the context limit. Compaction solves this by replacing the history with a summary, called the session memory. The Claude Cookbook recipe "Session memory compaction" (published January 16, 2026) shows two manual patterns for conversational applications, written in Python with the Anthropic SDK and `claude-sonnet-4-6`.

*Traditional compaction* is reactive. Nothing is summarized until the context is full, and the user then waits while Claude writes the summary. In the recipe's creative writing example, that wait was over 40 seconds.

*Instant compaction* is proactive. Once the conversation crosses a soft token threshold, the application generates the session memory in the background. By the time the user triggers a compaction or a hard limit is reached, the summary already exists and is swapped in.

Pick instant compaction when a person is waiting on the other side of the chat, as with a coding assistant, a creative writing tool or a customer service agent.

If you choose it, decide how often to refresh the summary. The first one is created after the initial soft token limit. From there you have two options:

- Update after every subsequent turn.
- Update periodically at natural breakpoints, for example every ~10k tokens or after 3+ tool calls.

For a picture of what a summary holds, the recipe's example is arranged under six headings: User Intent, Completed Work, Errors & Corrections, Active Work, Pending Tasks and Key References. Its Errors & Corrections entry records the three plot ideas that the user explicitly rejected.